**Q: Could someone paste a working curl for pulling our org's default Claude Code managed settings?**

This request calls the Claude Code Managed Settings API, which is in beta and limited to Claude Enterprise organizations:

```bash
curl https://api.anthropic.com/v1/organizations/claude_code/managed_settings/rbac_group_default \
    -H 'anthropic-version: 2026-10-21' \
    -H 'anthropic-beta: ce-claude-code-managed-settings-2026-10-06' \
    -H "Authorization: Bearer $ANTHROPIC_API_KEY"
```

Set `ANTHROPIC_API_KEY` to an organization-level Admin API key that has the `read:claude_code_managed_settings` scope. Keep the `anthropic-beta` line, because the request returns `404` without it, as it does for an organization not enabled for the beta. The `anthropic-version` header is optional. A successful response contains `type`, `settings` and `updated_at`.